A `tab_opened` state change reports a newly opened tab in the Claude API's browser use tool (`browser_toolset_20260801`). When a click opens a tab Claude didn't request, return an acknowledgment plus a `browser_state` block holding all tabs, with `"active": true` on whichever one your executor left active. Unreported, the tab would be discoverable only through a `list_tabs` call.

```json
{
  "type": "tool_result",
  "tool_use_id": "toolu_01EgTXj1FjE2FCTt2zNFWLao",
  "toolset_name": "browser",
  "content": [
    { "type": "text", "text": "Clicked element ref_5." },
    {
      "type": "browser_state",
      "tabs": [
        { "tab_id": "tab-1", "title": "Documentation", "url": "https://example.com/docs", "active": true },
        { "tab_id": "tab-2", "title": "Pricing", "url": "https://example.com/pricing" }
      ],
      "state_changes": [{ "type": "tab_opened", "tab_id": "tab-2" }]
    }
  ]
}
```